**A rendering rule for a complete progress feed**

An interface that shows everything Claude Opus 5.6 reports during agentic work follows a simple rule: render `text` blocks, and render any `thinking` block that isn't empty. The rule pays off once the request asks for progress-update blocks to be filled, since they arrive blank otherwise. What fills them is a summary of each update; the reasoning itself is not revealed. The request needs the `thinking-display-updates-2026-08-18` beta and the `"updates"` display value:

```text
thinking: {"type": "adaptive", "display": "updates"}
```